`"error"` and `"drop_block"` are the explicit values of `prefix_mismatch_behavior`, the Claude API setting for replayed `thinking` blocks whose preceding conversation was edited. Both values produced matching results on Claude Haiku 5.5 (observed 2026-10-14) and Claude Fable 5.2 (observed 2026-11-25 on the Claude API). Under `"error"`, the edited history returned a 400. Under `"drop_block"`, the thinking blocks that failed the check were dropped, and the reason given was `prefix_binding_mismatch`.